Half-finished seating charts sit in the `/workspace` directory of sessions that a wedding-venue company's agents haven't touched in days. The company runs self-hosted Claude Managed Agents and is about to go back to 0.17.0 after a troublesome upgrade. Its developer wants to know whether anything will clear out those quiet sessions automatically.

Idle cleanup can. It removes a session's `/workspace` files once the session has been idle for a set time. Two situations make it risky: running 0.17.x or earlier, and having restored the database from a backup. In either one, idle cleanup can delete files that are still needed. Release 0.17.0 falls in the first case, so the developer turns cleanup off before rolling back. On Kubernetes that means setting `dispatcher.retentionDays` to `0` wherever it's set, and on Docker Compose it means `CMA_SANDBOX_WORKSPACE_KEEP=0`, in both releases' files.